A launch plan for Claude account login has to include a review by Anthropic. That review follows when the developer publishes the OAuth app, which is the route to letting any Claude user sign in. Before then, sign-in works for the app's test users and nobody else. Sign in with Claude (beta) calls this starting state testing, and each new app begins there.